`thinking_effort` is a role config field in Anthropic's commerce-agents repository. A value of `None` turns thinking off, which a model older than 4.6 needs. The 5.5 models always think, so with `None` they run at `low` instead. A bare model id runs at the platform's default effort, so the manifests carry the effort explicitly, and the Agent SDK runtimes pass it in their options:

```
Agent SDK runtimes   options.effort
Manifests            model.effort
```